**I have a CSV and want to predict one of the outcomes in it, but I've never trained a model. Could Claude do that and tell me if it's any good?**

Yes, using code execution and file creation, which lets Claude run code in the conversation. Upload the CSV and ask Claude to build a machine learning model that predicts the outcome you care about. Claude uses Python to train a model on your data, then explains what it did, including the quality of the model and the results. You can ask it to output a report summarizing the work. Uploads are limited to 30MB per file.